Hoping to save a round trip, the author of a construction-bid summarizer merged two storage updates into one call and assumed that the valid half would go through if the other half was refused.

Merging is supported, but the assumption is wrong. For a workspace on Enterprise Frontier Safeguards (EFS, in beta), one Admin API request to `POST /v1/organizations/workspaces/{workspace_id}` can carry both customer-owned storage fields:

- `inference_data_privacy.safeguards_storage`, shown in the Claude Console as **Sealed Safety Data storage**.
- `inference_data_privacy.transcripts_storage`, shown as **Safety Case and Transcript storage**.

Each is set to type `external` with the same bucket ID. If a check fails on either field, Anthropic stops the whole request. The script should read `error.details.error_code` and the `message`, fix the cause, and send both fields again. One thing to verify beforehand is that the Amazon S3 bucket can receive Transcripts and Safety Cases.